A whole veloVI RNA velocity analysis can be run in a single call that hands back two things: an AnnData object carrying the velocity, and the trained model. The work happens on a copy of the input AnnData. By default the call uses 2000 velocity genes (`n_top_genes=2000`), 500 training epochs (`max_epochs=500`), and layers named `"spliced"` and `"unspliced"` (`spliced_layer`, `unspliced_layer`). The veloVI reference in the scvi-tools skill of Anthropic's bio-research plugin defines this pipeline as `run_velocity_analysis`.

```python
adata_velocity, model = run_velocity_analysis(adata)
```